A price-comparison startup notices that its shopping agent never looks anything up online. The agent uses the default toolset, sessions run, and the logs show no errors. The only recent change is a move to a newly installed self-hosted Claude Managed Agents server.

Web tools are off after installation and need a server setting. Until they're set up, agents with the default toolset run without web tools, and no error is returned, which is why the logs look healthy.

The behavior is louder when a web tool is named explicitly: an agent that names a web tool and leaves that tool on can't be saved. To get lookups working, the startup sets up web tools on the server, which should be done before creating the agents that use them. Web tools also depend on the server's inference provider, so that needs checking as well.